**`fallback_message` supplies the model for a switched thread**

`fallback_message`, an entry in a response's `usage.iterations`, contains a `model` value naming the fallback model that answered. To move a Claude API message thread (beta, `message-threads-2026-08-12`) to that model, build a new create request in three steps: copy that value into `model`, omit `fallbacks`, and pick parameters that the model accepts. Review the parameters instead of reusing them blindly. The fallback attempt might have run with settings other than yours, so the API might reject values carried over from your first request.